A student learning the Model Context Protocol (MCP) wants to correct a paragraph in its documentation, but she cannot find a named owner for that part and worries the fix will go nowhere.

Parts of MCP that have no dedicated maintainers, documentation being one example, are the responsibility of the Core Maintainers, the group that steers the project's overall direction. These components follow the standard contribution guidelines, which means changes arrive as pull requests.

She opens a pull request with her correction. Maintainers handle the review. If a change turns out to be significant, the maintainers escalate it to Core Maintainer review. The lack of an assigned owner does not call for any special route: the ordinary pull request is the right one.